Some claude.ai artifacts have many components and need state management, routing or shadcn/ui components. For that kind of work, Anthropic's anthropics/skills repository on GitHub offers a toolset built around React, Tailwind CSS and shadcn/ui, published as the skill named web-artifacts-builder. A simple artifact that fits in one HTML or JSX file falls outside its scope, since the skill is intended for elaborate HTML artifacts made of multiple components.